Rafael is writing a cooking assistant that should remember that a user is vegetarian. He sees two separate problems. Something has to judge which remarks are worth keeping, and the kept notes have to show up in each new conversation without anyone asking for them.

The memory system in Stage 3 of Anthropic's Agent SDK workshop, which uses the SDK's Python API, solves these with one mechanism each. Saving uses a tool, a capability that the model chooses to call, so the model decides what to save. Recall uses a hook, a callback that the SDK fires automatically on a lifecycle event and that the model doesn't see. The hook injects the saved memories into every new conversation. For Rafael, the tool lets the model store "vegetarian", and the hook puts that note in context the next time the user opens a chat.